Before signing off on a spreadsheet, a reviewer may ask two questions: which cells differ from the earlier version, and did a person or an AI agent make each edit? Both are answered by Rockhopper MCP, according to its Claude marketplace listing, which describes version comparisons as exact "down to the cell." The comparison covers files enrolled in the team's Rockhopper workspace.